Hana runs survey analysis for a market-research firm and sends answers to Claude in bulk jobs. She writes each job's ID and size into a separate log file so that she can match jobs with traces later.

OpenTelemetry spans for the Message Batches API, named `anthropic.messages.batches.<method>` and emitted by both the Anthropic SDK and the Claude API, hold both values.

- `anthropic.message.batch.id` is a string with the ID of the batch that the method acts on, or of the new batch for `create`. It is absent on `list` and on a failed `create`.
- `anthropic.message.batch.request_count` is an `int` with the number of items in the `requests` array. It appears only on `create`.

Hana can filter on the batch ID to follow the calls for one job and read its size from the `create` span. A search by ID won't return failed submissions.